**`roles/aiplatform.user` and other Google Cloud setup for a `vertex` upstream**

`roles/aiplatform.user` is the IAM role to grant the gateway's service account, on the project, when a Claude apps gateway uses a `vertex` upstream to reach Google Cloud's Agent Platform. A custom role containing `aiplatform.endpoints.predict` works in its place. Two more steps complete permissions and model access: enable Google Cloud's Agent Platform API (`aiplatform.googleapis.com`), and enable the Claude models for your project in Model Garden. The models publish to specific regions, so check each model card for the supported ones.